The list version's ID, which starts with `elst_`, is one of three things a Claude Platform company records for each customer ("end customer") it checks against Anthropic's zero data retention (ZDR) eligibility list. The other two are the date and the result. The ID is needed later to mark each eligible end customer. Marking matters because a match doesn't switch ZDR on by itself: the company also has to mark the end customer as eligible and separate their traffic. Nothing is required from the end customers.